**Logging the credit result for each retry**

An application that retries a refused Claude API request several times, using fallback credit (beta), needs to record a result for every attempt, because each outcome applies only to its own response. For streaming calls, the outcome can be read from the `message_start` event, and it is repeated in the final `message_delta`. The field to log is the `usage.fallback_credit` object. Of the fallback betas, only `fallback-credit-2026-07-01` supplies it.